A scanner that spots classified material in outgoing email already runs at an aerospace parts supplier. A developer there wants the same scanner to look at what staff type into Claude, and to stop a match before the model reads it.

This is data loss prevention (DLP), the most common deployment of Inference hooks for Claude Enterprise organizations. The developer builds an AI security server, an HTTPS service that receives a `POST` from Anthropic carrying the conversation transcript. The server forwards the transcript to the DLP scanner. A clean result returns `{"action": "allow"}`. If the prompt carries regulated or classified material, the server returns a deny verdict with a `deny_reason` for the user, and the request never reaches the model.

The scanner has to answer within the configured verdict timeout, which is 5 seconds by default.